File tools are how an agent handles memories in a self-hosted Claude Managed Agents sandbox (beta). The worker opens each store's directory to the very tools the agent uses in its working directory. A call to `write` or `edit` touches only the local copy on the sandbox's disk. The memory store receives the change when the worker next syncs. An SDK worker, meaning `EnvironmentWorker` from the Python, TypeScript, or Go SDK, additionally uploads such changes when the session goes idle.